**Which import lines do I need for Zoom's prebuilt web video UI?**

You need two, one for the library and one for its stylesheet. The ui-toolkit/web skill, part of the partner-built Zoom plugin in the anthropics/knowledge-work-plugins repository, opens its minimal working example for the Zoom Video SDK UI Toolkit with these lines:

```javascript
import uitoolkit from "@zoom/videosdk-zoom-ui-toolkit";
import "@zoom/videosdk-ui-toolkit/dist/videosdk-zoom-ui-toolkit.css";
```

The first line brings in the library as `uitoolkit`, the object on which the example later calls `joinSession`. The second loads the CSS file, which the skill's rules say to always import. The two paths are spelled differently in the example: the library comes from `@zoom/videosdk-zoom-ui-toolkit`, while the stylesheet path begins with `@zoom/videosdk-ui-toolkit`.